Asking what makes one piece unlike any other work is a way of examining its value. In AI Fluency for Creative Work, a course on Claude Academy, the answer to that question is called Distinctiveness. It belongs to the Creative Value Lens, the course's three-part tool for analyzing creative work, where learners weigh it together with the other two dimensions, Expression and Connection.